**Which tools does `draft-announcement` call, and in what order?**

The Slack plugin's `draft-announcement` command names two tools, and Claude is told to use them after the user has approved the announcement text:

1. `slack_search_channels`, to find the ID of the target channel.
2. `slack_send_message_draft`, to create the draft in Slack.

The channel lookup comes first and the draft creation follows. Despite the word "send" in the second tool's name, the command uses it to create a draft. These instructions are in `partner-built/slack/commands/draft-announcement.md` in the GitHub repository anthropics/knowledge-work-plugins.